# Five mistaken beliefs about moving from Claude Opus to Claude Fable 5.2

**"No `thinking` field means no thinking."** That holds for Claude Opus 4.8. A Messages API request to Claude Fable 5.2 that omits the field gets adaptive thinking, where the model chooses when and how much to reason. A `thinking` block may then lead the response, which makes `content[0].text` an unsafe way to fetch the answer. Filter the blocks on their `type`.

**"The `thinking` field is data my code can act on."** Treat it as text for display and nothing more. To get summaries a person can read from Claude Fable 5.2, set `thinking.display` to `"summarized"`.

**"One request body works for both models."** The `speed` field breaks this. Fast mode, requested with `speed: "fast"`, is supported on Claude Fable 5.2 in Messages API requests and unavailable on Claude Opus 4.8, which returns an error. An application using fast mode on the newer model leaves `speed` out of everything still sent to Claude Opus 4.8, retries included.

**"New instructions mean rewriting the conversation."** Applications built on Claude Opus 4.7 or earlier sometimes rebuild the history to change instructions partway through. On Claude Fable 5.2, send a mid-conversation system message, and keep the history append-only.

**"Prefilling the assistant turn is still how to shape a reply."** A prefill is text the developer supplies as the start of the assistant's response. Code coming from Claude Opus 4.5 or earlier drops prefills and states the wanted behavior in the system prompt. Where a prefill once began every answer with a heading, the system prompt now asks for that heading.